Overnight, a lab's protein analysis pipeline halts partway through a very long job. In the morning a scientist wants to nudge the agent but fears losing the simulations still in flight.

In Claude Managed Agents (beta) with async tools, several stops on the primary thread are gentle on the agent's scripts. After a `billing_error`, a `tool_use_limit_reached_error`, a `compaction_limit_reached_error`, or another `exhausted` error from a model request, new tool calls can still run. An `exhausted` error is a `session.error` event whose `retry_status` has the type `exhausted`. The scientist's next message leaves the scripts open, and the agent can read it before they end.

One exception concerns billing. Following a `billing_error`, the `auto` permission policy can deny a call because of that error, so a denied call at that point may trace back to billing.